A direct message (DM) with Claude in Claude Tag is the starting point for work that Claude should do under your own account, in your own tools, and that only you will see. Inside a DM, Claude acts as an extension of you. A channel gives Claude a different identity, because there it works under its own name. The DM suits questions, tasks, or responsibilities that belong to you alone.